A dynamic workflow in the Claude Managed Agents beta takes Claude out of the relay role between agents. Claude writes the orchestrating program, and from then on the program carries context and results from one agent to another with no direct involvement from Claude. The main session thread is left free for two things: communicating with the user, and checking in on one or several running workflows to report on their progress.